Consider an application with a pause button that interrupts a Claude Managed Agents (beta) session while dynamic workflow runs are open. Its resume button cannot simply reopen the stream and wait, because the runs might stay where they are until the agent is told to go on. Resuming has two steps. First, if the session shows `idle` with `budget_reached`, the application raises or removes the budget. Second, it sends the agent a request to continue its runs, delivered as a `user.message`.